**Q: I installed the `mcp-server-dev` plugin and now I'm looking at three skills with similar names. I haven't decided how my MCP server should even be deployed yet. Which one am I supposed to begin with?**

Begin with `build-mcp-server`, which is the plugin's entry point. You don't need to settle on a deployment first, because that choice is part of the skill's job. It interrogates your use case, picks a deployment model and a tool-design pattern for your Model Context Protocol (MCP) server, and routes to the specialized skills. Those are `build-mcp-app`, which adds interactive UI widgets rendered inline in chat, and `build-mcpb`, which packages a local stdio server with its runtime.